# Troubleshooting: Claude Code misbehaves behind an LLM gateway

An LLM gateway forwards Claude Code requests to a model provider. The entries below connect problems in Claude Code sessions to the gateway requirement worth checking.

## Real sessions get `403`, but short test requests pass

Look for a web application firewall (WAF) in front of the gateway. Claude Code prompts contain source code and XML-style tags, and these match cross-site-scripting body rules. Short test requests get through the same WAF, so they do not reveal the problem. Exempt the gateway's path from request-body WAF inspection.

## The gateway holds a response until it is complete

Buffering the whole response violates the streaming requirement. Configure the gateway to pass server-sent events through as they arrive, and make sure keep-alive pings are forwarded along with the other events.

## Claude Code no longer recovers from upstream errors

Automatic recovery in Claude Code matches on the wording of errors. If the gateway wraps upstream errors in its own envelope, recovery breaks, so return them unmodified. The exception is an envelope whose message carries one of the `capability_rejected:` tokens, which a Claude apps gateway substitutes for cloud providers' error wording.

## Requests lose their body or credential, or model discovery fails

Check whether the address developers use redirects to the gateway. On inference requests, a redirect can drop the request body or strip the credential header. Model discovery, the feature that fills Claude Code's model picker from the gateway, counts any redirect as a failure so that the credential cannot leak to a redirect target. Avoid the redirect and serve the gateway at the exact address you distribute.